**Q: Small Business plugin: how do I kick off setup, and how long does it take?**

Say "get me started". That phrase triggers smb-onboard, the onboarding skill in Anthropic's Small Business plugin, and being triggered on it is the first item in the skill's happy-path pass criteria.

Expect about 15 minutes, going by the skill's example transcript. In it, Claude opens the first session with a made-up hardware store owner by saying: "Welcome! I'm going to walk you through getting set up — takes about 15 minutes and ends with me knowing enough about your business to be immediately useful. Ready?" The owner in that example begins with no tools connected.